**Triggering a Claude skill from a spreadsheet, deck, document or mailbox**

Two routes bring a skill (specialized knowledge and workflows for Claude) into play while you work in Microsoft 365. One is to write your request in ordinary language and let Claude pick up a relevant skill on its own. The other is to type `/` in the sidebar, look at the list, and select an entry such as `/deck-check` or `/debug`. Both draw on the skills you've enabled in your Claude settings, and both work in the Claude for Excel, PowerPoint, Word, and Outlook add-ins.